**File types Claude can make in a Personal Finance chat**

Personal Finance in Claude lets Claude use your linked accounts in a chat. In a chat that uses those accounts, Claude can make plain text files, such as .csv, .md and .html, and it can show text and tables directly in the conversation. Other outputs are less certain there: once the linked accounts have been used, Claude may not be able to run code, create Word, Excel, PowerPoint or PDF files, or publish an artifact.